**An uncached request after changing models in Claude Code**

In a Claude Code session, the entire conversation is read again without the cache on the first request that follows a change of model. The reason is that prompt caches are kept separately for every model rather than shared between them. Expect this full uncached read when you move to another model partway through a session, which is done with the `/model` command.